A chart whose label shows the new figure while its bar still reflects the old one misleads the reader. Avoiding that outcome means changing the data behind the chart, so that bars and lines shift to match the new numbers. Deck-refresh, a skill in the anthropics/financial-services GitHub repository for swapping new values into an existing deck, therefore directs Claude to edit the chart's underlying series values and not to stop at relabeling.